An aircraft maintenance planner tries to process an enormous PDF manual, and his script struggles as soon as it opens the file. For large PDFs, the pdf skill's reference in Anthropic's anthropics/skills repository gives three pieces of advice. The first is to use streaming approaches instead of loading the entire PDF into memory. The second is to split large files with `qpdf --split-pages`, an option of the command-line tool qpdf, which can divide a file into groups of pages:

```bash
qpdf --split-pages=3 input.pdf output_group_%02d.pdf
```

The third is to process pages individually with pypdfium2, the Python binding for PDFium, which lets a script loop over a document page by page:

```python
import pypdfium2 as pdfium

pdf = pdfium.PdfDocument("document.pdf")
for i, page in enumerate(pdf):
    textpage = page.get_textpage()
    text = textpage.get_text_range()
```